For Claude to match logins to seats, Google Workspace has to send the same address during SCIM provisioning and at SAML sign-in. An admin of a Claude Enterprise plan or SCIM-provisioned Console organization achieves this by correcting three settings and saving them. On the SAML side, both the Name ID and the email attribute in the Attribute mapping step should use Basic Information → Primary email. On the SCIM side, under Apps → Web and mobile apps → [Claude app] → Auto-provisioning → Attribute mapping, the email attribute should map to `primaryEmail`. A full provisioning re-sync must follow.